Five summary numbers describe the final pipeline in the Claude Cookbook's July 2024 guide to retrieval augmented generation. Their JSON keys are `average_precision`, `average_recall`, `average_f1`, `average_mrr` (MRR stands for Mean Reciprocal Rank) and `end_to_end_accuracy`. A sixth key, `name`, identifies the pipeline as "Summary Indexing + Re-Ranking". The guide's Python evaluation code writes this record with `json.dump`, and the destination for Level 3 is `evaluation/json_results/evaluation_results_level_three.json`.